Delete Bundle Domain, the beta Claude API method that deletes a Claude Tag Bundle Domain, has four error codes with HTTP status 403:

- `api_key_scope_missing`
- `claude_tag_writes_not_enabled`
- `compliance_configuration_restricted`
- `organization_level_scoped_api_key_required`

Whichever one applies is returned in the response body as the value of `error.details.error_code`. The method can additionally return the general Claude API HTTP errors.